To find out whether a Claude Managed Agents (beta) project is exposed to the Claude API restrictions on cloud sandboxes with `limited` networking, ask two questions. Does code inside the sandbox call the Claude API? Is that code permitted to reach `api.anthropic.com`? The restrictions apply when both answers are yes. The second answer comes from a setting whose name varies by SDK language: `AllowedHosts` in Go and C#, `allowedHosts` in PHP and Java, and otherwise `allowed_hosts`.